The **Continue** button in the Claude Code extension for VS Code completes a manual sign-in for cases when your browser doesn't open on its own. First, go to the URL shown in the chat panel and sign in there. You receive an authorization code. Return to VS Code, paste that code, and click **Continue**.